Claude Platform's "Model deprecations" page reports the lifecycle status of every Claude model, and its address is https://platform.claude.com/docs/en/about-claude/model-deprecations. A lifecycle status describes where a model currently stands; Claude Sonnet 5, for example, is "Active (legacy)", meaning it remains available while Claude Sonnet 5.6 is the current Sonnet model. Because the page is not limited to one model, a developer can use it to check Claude Sonnet 5, Claude Opus 5.6, Claude Haiku 5.5 or any other Claude model.